Before funding a design campaign, a biotech programme lead asks how often the scoring step recognises proteins already known to bind the target. Binder Gauntlet's back-tests page, in Anthropic's life-sciences repository, counted this for PD-L1 using the mean interface confidence (ipSAE) of ESMFold2 fast, ESMFold2 full and Protenix. Counting each antibody once, five of nine known binders scored with the binder anchors, the reference binders natural and engineered PD-1. Those five were the two anchors themselves (0.83, 0.84), avelumab's variable region or Fv (0.83, 0.82 in its two orientations), the de novo binder DBL2_02 (0.81) and BMS-936559's Fv (0.64, 0.68). DBL1_03 was marginal at 0.34: the full ESMFold2 configuration placed it on all five seeds (0.57–0.66), and neither other program did. Six of nine binders therefore sat above every negative, DBL1_03 by only 0.10.